A recipe app saves conversation state in a database column that holds only a limited number of characters. When Claude refuses a request, the app stores the credit token from the refusal, reads it back, and retries on another model. The retry fails with a 400 `invalid_request_error`:

```text
fallback_credit_token: invalid or malformed
```

The app is using fallback credit, a beta Claude Platform feature (beta header `fallback-credit-2026-07-01`) that lets a refused request be retried on another model without paying to cache the conversation twice. This particular error means the token was changed or cut off before it reached the API, which is what a short column would do to it.

There are two fixes. The developer can send the token exactly as it was received, which here means widening the column so nothing is truncated. Otherwise the app can retry the request without the token.